`https://identity.anthropic.com/issuers/` is the prefix to look for when a customer hands you the URL that will appear in the `iss` claim of their Claude Managed Agents workload authorization grants, which are beta JWTs identifying agents. Accept the URL only over a channel that lets you confirm who the customer is, and save it in full against their account or accounts. This one-time step per customer is how you trust a customer issuer.